At a property-management software firm, the cloud team sends a colleague a long string that begins with `projects/` and says the key is ready for Claude. He is the Organization Admin on Claude Platform and has to register it.

The string is the full resource name of a Google Cloud KMS key. It is what the Claude Console needs for customer-managed encryption keys (CMEK), which protect workspace data with the firm's own key. On the Data retention page:

1. Under **Encryption keys**, click **Add key** and enter a **Display name**.
2. If the dialog box asks for a provider, select **Google Cloud KMS** and click **Continue**.
3. Check that the key has the **Organization label** shown in the dialog box. Verification fails without it.
4. Paste the full resource name into **Key resource name** and click **Add**.

Verifying the key and attaching it to a workspace are separate steps that follow.